Troubleshooting a 403 from Google's managed Claude service on Agent Platform should include a look at which model the request names. If it is `claude-opus-5-6`, check the Google Cloud project: is data sharing turned on, or has zero data retention been approved for that model? An answer of no to both explains the failure. Claude Models on Google Cloud (Google managed) requires one of the two for all Claude Opus 5.6 calls and rejects them with a 403 error otherwise.